A climbing gym chain has stopped the containers linking Claude to its class sign-up system on both of its hosts. The developer figures the leftover files are harmless, and a copy of them also sits on a backup drive.

Those files hold the stored credentials of a Claude Enterprise MCP tunnel. The final removal step deletes them on every install, so that a new install doesn't use the same certificate authority (CA) again. On Docker Compose, that means deleting the install's `data/` directory on each host:

```bash
sudo rm -r /path/to/mcp-tunnel/data
```

The full path matters because it protects other directories that are also called `data`. This step comes after an Owner has archived the tunnel in claude.ai. The backup copy has its own condition: the developer deletes it when no install uses the CA any longer.